After a quick edit to a config file, every request from a chemistry homework helper built on `claude-fable-5-2` comes back with a 400 error. The developer had typed the date in a beta flag from memory while setting up a backup model for declined questions.

That backup is the Claude API's server-side `fallbacks` parameter, a beta that re-runs a refused request on another model within the same call. The accepted beta value depends on the parameter's form. The array form, which names the fallback model, takes `server-side-fallback-2026-06-01` or `server-side-fallback-2026-07-01`. The scalar form, `fallbacks: "default"`, needs `server-side-fallback-2026-07-01`. Any other `server-side-fallback-*` value returns a 400. Since the July value serves both forms, this Python call uses it:

```python
response = client.beta.messages.create(
    model="claude-fable-5-2",
    max_tokens=16000,
    betas=["server-side-fallback-2026-07-01"],
    fallbacks=[{"model": "claude-opus-4-8"}],
    messages=[{"role": "user", "content": "..."}],
)
```